The stakeholder-update skill in Anthropic's Product Management plugin ends its workflow with a step called Review and Deliver. Once the update is generated, Claude is told to ask whether the user wants to adjust tone, detail level or emphasis. It also offers to format the update for the delivery channel, which may be email, a chat post, a doc or slides. If a chat tool is connected, Claude offers to draft the message for sending.